A security reviewer at a company where every shell exports a corporate proxy variable is auditing how sandboxed commands reach the network. She wants to know whether the protection against allowed names resolving to internal addresses still applies. In Anthropic Sandbox Runtime (srt), that protection is the resolved-address check, and it is not evaluated for connections routed through `parentProxy` or `mitmProxy`. This includes a parent proxy picked up from `HTTP_PROXY` or `HTTPS_PROXY` in srt's own environment. That upstream hop resolves the name and owns its own address policy, so her review should examine that proxy's rules. She should also note that the check governs only what srt's proxy dials: on macOS, `allowLocalBinding` separately lets the sandboxed process connect to loopback ports without going through the proxy at all.